A 400 error while trying to hide a dream from the default list is what the Claude API's Dreams API (research preview) sends back when the job hasn't finished. Dreams are asynchronous jobs that write a reorganized memory store, and one that is `pending` or `running` cannot be archived in that state. The fix is a matter of order: cancel the dream, then repeat the request to `POST /v1/dreams/{dream_id}/archive`, the Archive a Dream endpoint.